**Blocks that look blank but are not**

In a logged Claude API response, a reasoning block may show no text at all, which is the default. Cleanup code that treats it as empty and skips it has removed reasoning from the replayed conversation. On Claude Mythos 5.2, Opus 5.5+ and other models with preserved thinking, where replayed reasoning is checked by the API, this counts as filtering, and filtering or reordering `thinking` and `redacted_thinking` blocks is a known cause of breaks. The content that matters is not in the `thinking` text. It travels in the block's `signature`.